To show whether targeted improvements made a Retrieval Augmented Generation (RAG) system with Claude better than a basic pipeline, Anthropic compared before and after values on five measures. End-to-end accuracy is one of them. The other four are the averages of Mean Reciprocal Rank (abbreviated MRR), F1 score, recall and precision. This is the metric set of the Claude Cookbook RAG guide from July 2, 2024.